**Our agent UI went quiet after the Opus 5.6 switch, with no errors**

*On Claude Sonnet 5 the UI showed running commentary between tool calls. On Claude Opus 5.6 most of it vanished and the logs are clean. What changed?*

The default output changed, and it raises no error. Claude Opus 5, 4.8, 4.7, 4.6, 4.5, 4.1 and Claude Sonnet 5 put all text between tool calls in `text` blocks. Claude Sonnet 5.5, with the `between_tools` thinking type, returns a summary in each progress update.

Claude Opus 5.6 treats between-tool text longer than a sentence or two as a progress update and hides it by default, along with reasoning, by leaving `thinking` blocks empty. An interface can therefore stop showing commentary or reasoning summaries. Set `display` in `thinking` to `"updates"` (beta) or `"summarized"` to get summaries.